**I'm a fairly new admin for our Claude Enterprise organization, and people are asking to share their skills with whole groups. What exactly do I need to switch on?**

There are two settings, and possibly a third check. First, go to Organization settings > Plugins & skills and turn on "Share with groups". Second, open the relevant group in Organization settings > Groups and choose who can share with it, since groups are visible only to admins by default. Both steps are needed. Finally, if your organization uses custom roles, each member's role must also allow skill sharing with groups, so check the roles of the people asking. Anthropic announced this feature as a beta on August 13, 2026.